Before a Monday meeting, a private equity vice president has to report on buyer interest. Her questions come at several levels: activity across the whole deal workspace, on one document, through one shared link, and in a single viewing.

The Papermark plugin for Claude lists an analytics tool named for each of those levels. They are `get_dataroom_analytics`, `get_document_analytics`, `get_link_analytics` and `get_view_analytics`. A data room is Papermark's secure workspace for deal documents, and links are the secure share links that users generate. The plugin also has a `get_visitor` tool.

Papermark's Claude marketplace listing says users can review page-level analytics to see what buyers and investors are reading, and that they do this in natural language. With Claude connected to her Papermark data room, she can ask for the analytics she needs in plain sentences.